A law student who wants bar exam practice aimed at weak subjects and at the jurisdiction where they will sit the bar, with misses tracked and recurring errors revisited, is the user Anthropic had in mind for one skill in its claude-for-legal repository on GitHub. Practice comes as essays or as MBE questions, the MBE being a component of the traditional Uniform Bar Exam. Requests like "test me for the bar", "practice essay", "MBE questions" and "bar prep" are the intended triggers. The skill is `bar-prep-questions`, part of the law-student plugin.